**Reference sheet: where things sit in a Claude for Government Desktop deployment**

This sheet covers the deployment that Anthropic described on July 7, 2026, the day Claude Code and Claude Cowork became available in public beta in Claude for Government Desktop.

**The application.** Agencies deploy it with their standard MDM (mobile device management) platforms.

**Conversation history.** It is stored locally. The place of storage is the agency-managed device.

**Inference.** The model's processing of requests runs inside an environment that is FedRAMP High authorized.

**Usage exports.** These files carry metering data and nothing else. An agency can use them to respond to ATO (authorization to operate) and IG (inspector general) requests without moving sensitive material.

**ATO documentation.** Documentation that supports the agency ATO process is provided for security teams and authorizing officials.

**Configuration guidance.** For security teams evaluating the desktop deployment, Anthropic said that it was publishing its FedRAMP Secure Configuration Guide. The guide is public-facing, and customers can use it to configure their Claude for Government product securely.

**New capabilities.** According to Anthropic, these arrive for agencies on the same cadence as for its commercial users.

Taken together, the entries involve two locations. The agency-managed device holds the conversation history, and the FedRAMP High authorized environment is where inference runs.